**The resume loop in three steps**

The resume loop drives a Resumable Messages turn (Claude API, beta) through its pauses. It runs for as long as the latest response's `stop_details.resumption` has the type `available`, and each pass does three things:

1. Puts the response's complete blocks into `messages`.
2. Copies that response's token into `resumption.token`.
3. Sends the request again, altering only the fields that are allowed to change.

The loop exits once `stop_details` has no `available` token. At a stop such as `end_turn` or `tool_use`, there is no `resumption` field at all.